**Q: If our MCP client identifies itself by a metadata URL, we're stuck with `"none"` for token endpoint authentication, right?**

No. SEP-991, the Model Context Protocol (MCP) proposal created 2025-07-07, gives "none" as the `token_endpoint_auth_method` value for public clients, but it also notes that a client can use `private_key_jwt`. This is possible because a Client ID Metadata Document, the JSON file hosted at the HTTPS URL that acts as your `client_id`, can provide public key information. The field in your document would then read:

```json
"token_endpoint_auth_method": "private_key_jwt"
```

Keep in mind that SEP-991 is a Final proposal preserved as a historical record of the accepted design. The current MCP specification is the authority for today's requirements.